**`ClaudeAgentOptions` and `AgentDefinition`: defining the two kinds of agent**

In the Claude Agent SDK for Python, `ClaudeAgentOptions` defines the main agent, the one you talk to, and `AgentDefinition` defines a sub-agent, a worker that the main agent uses. The developer writes both definitions. Invocation is where they differ. Your code runs the main agent with `client.query()`, while a sub-agent is started by the main agent through the `Task` tool:

```python
Task(subagent_type="...", prompt="...")
```